To work out when the clock starts on retiring a Model Context Protocol (MCP) feature, look at the specification release rather than the proposal. A deprecation Specification Enhancement Proposal (SEP) reaching Final does not start the count. Counting begins on the release, as Current, of the revision containing the deprecation edits, which is the moment the feature becomes Deprecated and its minimum deprecation window opens.